The claude-md-improver skill, part of Anthropic's CLAUDE.md Management plugin, defines the last four of its eight recommended CLAUDE.md sections as follows. Environment covers required variables and setup. Testing covers commands and patterns. Gotchas covers quirks and common mistakes. Workflow covers "when to do what". The skill says to include only the sections that are relevant in CLAUDE.md, the file from which Claude Code gets project context.